**Q: I'd guess a company like Harvey designs its architecture once and swaps in better models as they arrive. Is that how it went?**

A: No. At a May 2026 Code with Claude event, Niko Grupen, Harvey's Head of Applied AI, said each new wave of model capabilities required a full re-architecture of Harvey's platform. The waves were emergent reasoning, agentic automation, and planning and orchestration. As quoted in "The Claude Code guide for startups," he said his description of the architecture six months earlier would have been fundamentally different. He added: "If we hadn't been willing to say 'Hey, we need to scrap this and go agent native' we simply could not have these capabilities in our platform right now."